The **More actions** menu, marked by three dots at the end of each row on the Claude Console's App integrations page, holds the **Revoke** option for App Attest app integrations. An app integration is the registration that lets an iOS or macOS app call the Claude API from the device. Selecting **Revoke** and confirming stops a compromised or retired app. It is permanent and covers every bundle ID in the integration: outstanding tokens are revoked, and devices can no longer request new ones.